**Q: My TypeScript Agent SDK resume was rejected with a message about `--resume-drops-turn`. I was only trying to rewind and throw away one turn. What happened?**

That flag name comes from the `resumeDropsTurn` option, which works together with `resumeSessionAt` (resume at a specific message UUID). A resume that cuts off later messages is a truncating resume, and `resumeDropsTurn` holds the prompt UUID of the turn that it intends to discard.

Claude Code checks the range being discarded. If the range holds anything that can't be attributed to that turn, such as absorbed queued messages or task notifications, Claude Code refuses the resume and names `--resume-drops-turn` in the rejection.

The option needs Claude Code v2.1.223 or later, and only Agent SDK resumes and print-mode resumes read this pair of values.